Repeated turn-scoped reminders, system messages with `clear_at: "next_user_message"` appended across a tool loop, do not accumulate in what the model reads. Only the copies located after the last user message in `messages` are delivered, and a message of `tool_result` blocks counts as a user message. Older copies should be left where they are, not removed. This is a beta of the Claude Messages API that requires the `mid-conversation-system-clear-at-2026-08-21` header.